An `anthropic_skill` resource, when destroyed through the Anthropic Terraform provider (beta), takes every version of the skill with it. An `anthropic_workspace` resource behaves differently: destroying it archives the workspace for good and ends the workspace's API keys. Since the outcome depends on the type, these two cases don't predict the others. For any other resource type, the provider's deletion-protection docs page and the Terraform Registry describe what destruction does.